**How should I choose the domains for each web tool? Do I copy the same list to both?**

Choose them by different criteria. In Claude Managed Agents (beta), `allowed_domains` (Java and PHP: `allowedDomains`; C# and Go: `AllowedDomains`) is a per-tool allowlist.

For `web_fetch`, include only the sites the agent needs. Any URL it fetches can carry data to the site it points to, which makes this list a security control.

For `web_search`, include the sites you want results from and trust to be accurate. Results contain text from pages, so the list also decides whose text the agent reads. It has no effect on the query itself, which still reaches the search provider.